**Q: A colleague sent me a Claude Console link for our Enterprise Frontier Safeguards setup and it opened in a different organization than I expected. We use Claude Platform on AWS. What did I miss?**

A Claude Console link opens in whichever Anthropic organization your browser is currently signed in to, so the sign-in has to come first. Start in the AWS Console and go to the **Claude Platform on AWS** service page. Select **Admin**, then click **Sign in**. After that, follow the link again.

Those same steps are how you get the Admin role in the Claude Console, which you need in order to set up Enterprise Frontier Safeguards (EFS, in beta). Signing in through AWS therefore settles both your role and the organization that links open in.